# True or false: four claims about scripting Managed Agents with `ant`

Each claim concerns the `beta:` commands of the Anthropic CLI, `ant`.

**"The CLI has `--transform`, so the session loop has no use for `jq`."** False. The loop requires `jq`, along with `ant` 2.14.1 or later. With the event stream held on the descriptor `$stream` and each event reduced to `type`, `text` and `err` fields, `jq` picks the branch and prints the reply:

```sh
while IFS= read -r -u "$stream" event; do
  case $(jq -r .type <<<"$event") in
    session.status_idle|session.status_terminated) break ;;
    agent.message) jq -r '.text // empty' <<<"$event" ;;
  esac
done
```

**"When that loop exits, the agent has completed its task."** False. It breaks on termination or on the first idle status, even one where the session is waiting on the user.

**"An agent's version history can be read without `jq`."** True. Two `ant` commands are enough:

```sh
FIRST=$(ant beta:agents list --transform id -r --max-items 1)
ant beta:agents:versions list --agent-id "$FIRST" --transform '{version,created_at}' --format jsonl
```

`FIRST` receives one agent ID, and the output is a JSON line per version with its `version` and `created_at`.

**"A shell loop that works in a demo is the right base for an application."** False when the application must respond to `agent.tool_use` or `agent.custom_tool_use` events, recover from a dropped stream by reconnecting, or remove duplicates by comparing streamed events with `events.list`. Those needs call for the SDK. The shell loop's place is interactive exploration and demos.